# The `run_velocity_analysis` function for veloVI

RNA velocity estimates the future state of cells from unspliced RNA (newly transcribed, with introns) and spliced RNA (mature mRNA). veloVI is a deep learning approach to it. The scvi-tools skill in Anthropic's bio-research plugin (GitHub repository anthropics/knowledge-work-plugins) has a veloVI reference that wraps the whole workflow in one function, `run_velocity_analysis`. Its defaults are `spliced_layer="spliced"`, `unspliced_layer="unspliced"`, `n_top_genes=2000` and `max_epochs=500`. The function copies the input AnnData object, works on that copy, and returns the AnnData with velocity together with the trained model.

Its body, after importing `scvi`, `scvelo as scv` and `scanpy as sc`, is:

```python
adata = adata.copy()

scv.pp.filter_and_normalize(adata, min_shared_counts=20, n_top_genes=n_top_genes)
scv.pp.moments(adata, n_pcs=30, n_neighbors=30)

scvi.model.VELOVI.setup_anndata(
    adata,
    spliced_layer=spliced_layer,
    unspliced_layer=unspliced_layer
)
model = scvi.model.VELOVI(adata)
model.train(max_epochs=max_epochs, early_stopping=True)

adata.obs["latent_time"] = model.get_latent_time(n_samples=25)
adata.layers["velocity"] = model.get_velocity(n_samples=25)
scv.tl.velocity_graph(adata, vkey="velocity")

if "X_umap" not in adata.obsm:
    sc.pp.neighbors(adata)
    sc.tl.umap(adata)

return adata, model
```

Preprocessing comes first: filtering and normalization, then moments, which some visualizations need. Setup registers the two count layers, and training uses early stopping. Latent time (pseudotime derived from velocity) and the velocities themselves are each drawn with 25 samples. The velocity graph is computed for visualization. Neighbors and UMAP are computed only when no `X_umap` embedding exists, so an existing embedding is kept.

Two plots show the result, one of streamlines colored by cell type and one of latent time:

```python
adata_velocity, model = run_velocity_analysis(adata)

scv.pl.velocity_embedding_stream(
    adata_velocity,
    basis="umap",
    vkey="velocity",
    color="cell_type"
)

sc.pl.umap(adata_velocity, color="latent_time")
```